**Q: Claude Code can scan for security problems now, so can our team stop doing manual security code reviews?**

No. Claude Code does include automated security review features, and they are designed to help developers find and fix vulnerabilities before the code reaches production. They identify many common problems, such as SQL injection risks, cross-site scripting, authentication flaws, insecure data handling and vulnerable dependencies. They are meant to complement your existing security practices and manual code reviews, though, and they do not replace them. Keep your human reviewers and current security process in place, and use the `/security-review` command or the security review GitHub action as an additional check alongside them.